**Q: My understanding is that an abstract shouldn't announce "this is a technology paper" outright, and that the verbs should carry it. Does Anthropic's bio-research plugin agree?**

Yes. According to the plugin's Optimization Function Selection skill, a paper's abstract should state its evaluation framework implicitly, through word choice. The framework is the category under which the work should be judged, and the skill gives vocabulary for three of them. Basic science uses "reveals," "demonstrates" and "shows that". Technology uses "enables," "provides" and "makes it possible to". Application uses "solves," "addresses" and "improves". An author describing a new tool would therefore write that it "enables" an experiment, while an author reporting a biological mechanism would write that the work "reveals" it.